**Pin model requests to the US in Claude Managed Agents. Which field?**

Use `inference_geo`, placed in the `model` object. It pins the geography that serves the agent's model requests and takes one of two values, `"us"` or `"global"`. For an agent that should be served from the US, pass this as `model` when creating it:

```
{id: "claude-opus-5-6", inference_geo: "us"}
```

A bare string such as `"claude-opus-5-6"` can't hold the setting, so the object form is required. Managed Agents (beta) also honors the field for a single session: if you create a session with the `agent_with_overrides` form of `agent` and its `model` override contains `inference_geo`, that value is applied.